**Q: So if I create an action template in the email-agent demo from claude-agent-sdk-demos, it starts running on my mailbox by itself, right?**

No. Creating the template doesn't run anything. In the email-agent demo's action system, a template is a reusable definition: a `config` with a parameter schema, plus a `handler` function. During a conversation the agent fills in parameters that fit your situation, which produces an action instance. That instance shows up in the chat as a button, and the action executes with those pre-filled parameters when you click it.

The demo's action-creator skill contrasts actions with listeners on exactly this point: actions are user-triggered by a click in chat, while listeners are event-triggered and automatic.